**Q: Users of my Zoom SDK app get no sound, and the video looks smaller than it should. I suspect mic permission for the first and my container size for the second. Plausible?**

Both guesses match the troubleshooting table in the Zoom plugin for Claude, part of Anthropic's knowledge-work-plugins repository. It gives denied permission as a possible cause of no audio, and the solution is to request microphone permission before joining. The same applies to no video: request camera permission before joining.

For video that scales down, the possible cause listed is a container that is too small. The table says to make sure the container is at least 1280x720 for 720p.